**The spend shown for our eval is well below what we were billed. We use a model to grade the answers. Related?**

Quite possibly. In the `/claude-api build-eval` design, `cost_usd` is derived from each `results.jsonl` row's `model` × `usage`, plus `judge_model` × `judge_usage` when those are present. If the runner omits the judge fields, up to half of the real cost of a model-graded eval can be invisible. Record both on each row.

The runner itself never computes cost. The full viewer derives it when it is on disk; otherwise it is worked out at reporting time from the same fields. Because the rate follows the recorded model, swapping models can't carry a stale price along, and a swap that didn't take effect is visible.